A junior account manager at a small agency has to launch a spring push for a furniture client. The client has sent product photos, a short clip of a showroom, and a set of pictures meant to appear together in one ad. He wants help building all of it on Pinterest, but he doesn't want anything created before he has checked it.

Pinterest Ads by Markifact, a plugin in the Claude marketplace, addresses both points. Its listing says that Markifact's Pinterest Ads MCP builds campaigns, ad groups, and three kinds of ads: image, video and carousel. The photos suit image ads, the clip suits a video ad, and the picture set suits a carousel.

On his worry about control, the listing states, "Every change waits for your approval." Each campaign, ad group or ad holds until he approves it.